The Notion connector, which connects a Notion workspace to Claude, has four tools for listing pages, according to its Claude marketplace listing:

```
notion-list-recent-pages
notion-list-favorite-pages
notion-list-shared-pages
notion-list-private-pages
```

Each name starts with `notion-list-` and ends with `-pages`, and the word in between gives the category: recent, favorite, shared or private.